**We automate most of our org configuration, but I've been treating the IP allowlist as something with no API. Is that still right? We have both a Console org and a Claude Enterprise org.**

No, that's out of date. Since December 9, 2026, the Admin API can work with an organization's IP allowlist, and the capability covers both kinds of organization you run: Claude Console and Claude Enterprise (claude.ai).

It offers two operations: reading the allowlist and replacing it. The feature is in beta, and it has its own credential requirements, beta header, and limits, so check those before you add it to your automation.